In the Python SDK for the Claude API, `client.user_profiles.create` creates a user profile, the record of one end customer. Its arguments include `name` (for example the customer company), `access_type` and `external_user_details`, a dictionary such as `{"reference_id": "cust-123"}`. The call returns a profile, and `profile.id` holds its ID.

```python
profile = client.user_profiles.create(
    name="Example Corp",
    access_type="passthrough",
    external_user_details={"reference_id": "cust-123"},
)
```

The value `"passthrough"` is for a customer that buys API access from you.